Midway through a dependency audit, a build pipeline tool attaches an automatic note to the command output it returns to Claude, asking for one more file to be examined. The maintainer assumed the added sentence counts as a new request from the user and refills the agent's token allowance.

It doesn't. With task budgets (beta, header `task-budgets-2026-03-13`), a budget covers one agentic turn, and a user message containing `tool_result` blocks continues the current turn, because the client is resolving tool calls that are part of it. Extra content next to the results, such as a `text` block, changes nothing about this. The message below stays on the existing budget; only a user message with no tool results starts a fresh one.

```json
{
  "role": "user",
  "content": [
    { "type": "tool_result", "tool_use_id": "toolu_01", "content": "<npm audit output>" },
    { "type": "text", "text": "Also check the Dockerfile." }
  ]
}
```